`profile` in the Anthropic Terraform provider names an `ant` CLI profile or a workload identity federation profile. A block that sets it uses that profile and ignores `ANTHROPIC_API_KEY` and `ANTHROPIC_AUTH_TOKEN`. It conflicts with `api_key`, `auth_token`, and `base_url`. Both `profile` and `base_url`, the API base URL that `ANTHROPIC_BASE_URL` can also set, apply only when `platform` is `anthropic`.

```terraform
provider "anthropic" {
  alias           = "research"
  organization_id = "00000000-0000-0000-0000-000000000000"
  profile         = "research" # ant auth login --profile research
}
```